An internal reporting bot at a furniture retailer was built some time ago so that Claude could run Python on sales figures. A new engineer wants Claude to issue shell commands and edit files directly as well, but the bot's sandbox offers Python and nothing else.

The limit comes from the version of the code execution tool in the bot's Claude API requests. This tool gives Claude a sandboxed container to run code in, and the legacy version, `code_execution_20250522`, handles only Python. Bash commands and file operations arrive with the current versions, meaning `code_execution_20250825` or later. The engineer replaces the legacy tool entry with a current one:

```json
{"type": "code_execution_20250825", "name": "code_execution"}
```

Existing Python execution carries on working after the change. If the bot parses responses in code, that part needs review, because the current versions send different result block types.